To learn how many tokens Claude spent on thinking in a Messages API call, Python code reads `thinking_tokens` from `output_tokens_details`, which sits under the `usage` of the response returned by `client.messages.create`. A conditional guards against absent details by falling back to zero. The count of output tokens is one step shallower, at `response.usage.output_tokens`.

```python
output = response.usage.output_tokens
details = response.usage.output_tokens_details
thinking = details.thinking_tokens if details else 0
```